**Q: What worries me about gating releases with a Claude Code hook is the script itself breaking. If it hangs or never launches, can I make sure the release doesn't go out?**

Set `onFailure` to `block` on the command hook, the entry that names the script to run before Claude acts. Claude Code then blocks the action if the script can't start or times out:

```json
{ "type": "command",
  "command": "${CLAUDE_PROJECT_DIR}/.claude/hooks/release-gate.sh",
  "args": [],
  "onFailure": "block" }
```

Check two things before rolling it out. First, `onFailure` needs Claude Code 2.1.295 or later. Second, on Windows outside WSL, a bash release-gate script like this one can't start, so with this setting every release from such a machine is blocked.